**Stale settings and altered IDs in tagging code**

An owner may move a tag key between **Predefined values only** and **Any value** whenever they choose, so a copy saved by yesterday's run can be wrong today. In code for the Claude Admin API's project tags beta, the field to avoid persisting across runs is `allow_any_value`. A second habit to avoid is interpreting or modifying the identifier of a project. The value placed in `{claude_project_id}` is opaque and goes out exactly as it is.